**The admin side of selling eats my week: unread email, scheduling, logging, wrapping up. Does Anthropic's Sales plugin have anything for those chores?**

The "Your day" group in Anthropic's Sales plugin, from anthropics/knowledge-work-plugins, has five skills aimed at that work.

- `inbox-sweep` sorts unread customer emails by priority and drafts replies.
- `schedule-meeting` finds a time, drafts the invite, books it on your calendar and logs it to the CRM.
- `log-activity` logs a call, meeting or email to the right account, opportunity and contact in the CRM.
- `end-of-day` closes out the day, with calls processed, the CRM current, commitments captured and tomorrow's top three.
- `weekly-wrap` summarizes what closed, moved and slipped during the week, and what's on deck Monday.